The maker of a screenwriting app has seen a Claude capability described as not yet part of the standard API. His ordinary requests show no sign of it, and he is deciding whether to make it the heart of a paid tier.

Such capabilities are beta features, and a request opts in by naming one. Over HTTP the name goes in the `anthropic-beta` header. In a Claude SDK it goes in the `betas` parameter, and the SDK sends the header. Each feature's documentation gives the exact name.

```http
anthropic-beta: context-management-2025-06-27
```

That value enables the context editing beta. Before setting a price, he should weigh four risks of any beta, since all are experimental. Its behaviour can change in breaking ways, with notice. It can be deprecated or removed. Its pricing or rate limits can differ. Some regions may not offer it.